# Decision guide: which classic Zoom scope sends a chat message?

Several of Zoom's classic OAuth scopes include an API that sends a message in Zoom Team Chat. A scope is the permission an app holds for a set of APIs, and the pairings below follow the reference in the oauth skill of the Zoom plugin for Claude (anthropics/knowledge-work-plugins).

**Is the app a Chatbot?** Choose `imchat:bot`, which enables a Chatbot within the Zoom Team Chat client. It sends, edits and deletes Chatbot messages, and it also lists Link Unfurls.

**Does the app call Send IM messages?** That is the only API under `imchat:write`, described as sending a team chat message to a Zoom Team Chat user or channel. Its neighbor `imchat:read:admin` sends nothing. It views all users' history and channels through Get chat message reports and Get chat sessions reports.

**Does the app manage the current user's messages?** Take `chat_message:write`. Beyond Send a chat message, it updates, deletes and reacts to messages, marks them read or unread, and sends and uploads chat files. It can get a message or a forwarded message and list the user's chat messages. Creating and deleting reminders, adding, removing and listing bookmarks, and listing and deleting scheduled messages are also included.

**Must it act on all users' messages?** `chat_message:write:admin` widens the reach and keeps the send, update, delete, react, get, list, read-marking and file APIs. Be aware that its list omits every reminder, bookmark and scheduled-message API found in `chat_message:write`.